Claude Managed Agents is the part of Claude Platform that developers use to create autonomous agents. Its status is beta, and its beta header value is `managed-agents-2026-04-01`. An agent in this feature is a definition made of a model, system prompt, tools, MCP servers and skills. In the Anthropic Python SDK the creation call sits under the beta namespace:

```python
from anthropic import Anthropic

client = Anthropic()

agent = client.beta.agents.create(
    name="Coding Assistant",
    model="claude-opus-5-6",
    system="You are a helpful coding assistant. Write clean, well-documented code.",
    tools=[
        {
            "type": "agent_toolset_20260401",
            "configs": [
                {"name": "web_search", "enabled": False},
                {"name": "web_fetch", "enabled": False},
            ],
        },
    ],
)
```